An engineering manager at a travel-booking startup likes the idea of her developers setting up new feature switches by asking Claude. Her worry is that a casual request might slip past the approvals her team relies on, or alter something before anyone has agreed to it.

The Statsig connector for Claude sets conditions on changes. With write access, it can create resources and make authorized configuration changes in a Statsig project. Three limits come with that ability. The project's permissions apply. Its review requirements apply as well. Updates and sensitive operations require confirmation.

In practice, a developer on her team who authorized write access could ask Claude to update a feature flag. That update would require confirmation, and it would remain subject to the permissions and review requirements of the Statsig project.